**Got `tools: fetch_report description changed at char N` from `prefix_diff.py`. Meaning?**

That line identifies `tool_schema_changed`, a preserved-thinking break on the Claude API. The tool still has its name, but its description or schema text differs from what was sent earlier, so the `thinking` blocks you replay no longer match the conversation they were produced in.

The usual culprit is a definition assembled from a template or live state. Look inside `fetch_report` for today's date, a refreshed token, a live listing or a version number. Freeze every tool's text for the whole conversation: store the definitions exactly as you first sent them and replay that stored copy instead of rebuilding it.